**SDK names and empty values for `claude_project_id` and `tags`**

`claude_project_id` and `tags` are fields on rows of Usage and Cost Analytics API reports by project and project tag (beta, header `analytics-usage-cost-2026-08-24`). The project field is `claudeProjectId` in Java, `claudeProjectID` in PHP, and `ClaudeProjectID` in C# and Go, the two languages where `tags` becomes `Tags`.

| SDK | Empty project ID | Empty tags |
| --- | --- | --- |
| Python | `None` | `None` |
| Ruby | `nil` | `nil` |
| Java | `Optional.empty()` | `Optional.empty()` |
| Go | `""` | `nil` |